**This quarter's review deck came out great. Can Claude remember how we did it?**

Yes, by saving the request as a skill, which is a saved set of instructions for one task. In the chat where you built the deck, send a message that names the skill and lists its steps:

```text
Save the way we built this deck as a skill named territory-review. It should ask which quarter to cover, use the same Salesforce reports and stage definitions, cite the report and its pull date in every footer, and end with a slide of assumptions.
```

Save the skill when Claude finishes. If skills are off for you, keep your first message, the one that produced the deck, and reuse it next quarter instead.